**I'm reading through the Enterprise Frontier Safeguards bucket policy and one statement allows something instead of denying it. Why does the S3 service itself get to write into my bucket?**

That is `S3DeliversInventoryReports`, and it lets S3 deliver the bucket's inventory reports. In the Enterprise Frontier Safeguards CloudFormation template, the statement allows the service principal `s3.amazonaws.com` a single action, `s3:PutObject`, in two folders: `inventory/` and `safeguards-data/inventory/`.

Three conditions narrow it, and all must hold:

```yaml
Condition:
  StringEquals:
    aws:SourceAccount:
      Ref: AWS::AccountId
    s3:x-amz-acl: bucket-owner-full-control
  ArnLike:
    aws:SourceArn: {"Fn::Sub": "${RetentionBucket.Arn}"}
```

The source account has to be the account that owns the bucket, the source ARN has to be this bucket (`RetentionBucket` in the template), and the `s3:x-amz-acl` value has to be `bucket-owner-full-control`.